Lucía is assembling a team of agents for due-diligence reports. One helper she simply wants to reference, another she wants to name at version 3, and she also wants a stronger model on call. She is unsure whether one list can hold such different things.

The `multiagent.agents` roster of a Claude Managed Agents coordinator (beta header `managed-agents-2026-04-01`) can mix three entry forms. A plain agent ID string names a specialist. An object of type `agent` names a specialist together with a version. An object of type `advisor` names a more capable model that the primary thread consults mid-turn. In the Python SDK (`anthropic>=0.121.0`):

```python
multiagent={
    "type": "coordinator",
    "agents": [
        "agent_01Res...",
        {"type": "agent", "id": "agent_01Aud...", "version": 3},
        {"type": "advisor", "model": "claude-opus-5-5"},
    ],
}
```

Only one advisor entry is allowed, and it occupies the name `anthropic.advisor`, which no specialist can use.